Assignment logic in a ticket router can run on the intent label by itself and set the summary aside. Getting the label in isolation takes one regular expression over Claude's response text, shown here in Python:

```python
import re

summary_and_intent = (
    "<summary>User leaves a positive review of their experience.</summary>\n"
    "<intent>Support, Feedback, Complaint</intent>"
)
intent_match = re.search(r"<intent>(.*?)</intent>", summary_and_intent, re.DOTALL)
intent = intent_match.group(1).strip() if intent_match else ""
```

This separation works because the classification prompt has Claude place the summary and the intent in their own XML tags.